**Keeping repositories that were added to a Bundle in claude.ai**

A script that sends its own saved repository list to a Claude Tag Bundle can drop a repository that someone added in claude.ai, because any entry absent from a submitted list is removed. The safe order is to read the current list, merge in the entries worth keeping, and then send the result. The request involved is Update Bundle Repositories, which takes the write access list, the read-only list, or both together. It belongs to the Claude Tag API, which is in beta and limited to Claude Enterprise organizations.